Thirty exchanges, counted as user+assistant pairs, is the limit on how much of a session accompanies feedback about the TRES Finance plugin for Claude Code; only the most recent 30 are included, not the whole history. Messages appear on `USER:` and `ASSISTANT:` lines, a tool invocation is written as `TOOL_CALL: <tool_name>(arg1=value1, arg2=value2)`, and its outcome appears on a `TOOL_RESULT:` line as a one-line summary. This limit and layout define the `conversation` excerpt in the `tres-request-skill-update` skill.